When a device sends data up to a Claude desktop app over Bluetooth LE, it notifies on characteristic `6e400003-b5a3-f393-e0a9-e50e24dcca9e`, called TX. Data going the other way is written by the desktop to `6e400002-b5a3-f393-e0a9-e50e24dcca9e`, called RX. Both belong to service `6e400001-b5a3-f393-e0a9-e50e24dcca9e`, which is the BLE Nordic UART Service, the de-facto serial-over-BLE standard and the transport chosen for the Hardware Buddy BLE Protocol.